**Asking for 500 rows at once**

Five hundred rows in a single page is possible for some lists in the Plugins API, which serves Claude Enterprise organizations, and not for others. A plugin's versions and the organization's marketplaces allow pages as large as 1,000, whereas plugins, shares, and installation settings stop at 100. The newest items lead every list. Page size is set with `limit`, whose smallest accepted value is 1 and which is 20 when left out.